**Briefing: Parcha and the Claude Agent SDK**

*The company.* Parcha helps banks and fintechs onboard customers efficiently with stronger compliance. Its product uses AI to scale customer due diligence, the checks a financial institution runs on the businesses and individuals it takes on. Airwallex, Pipe, Flutterwave and Alloy are among the fintech companies it serves.

*The constraint.* According to Parcha CTO Miguel Rios Berrios, the company had always struggled to capture the unique workflows of every fintech or bank, and this limited the types of customers it could serve. He said that adding the Claude Agent SDK to the platform let the product "adapt to each of our customers' unique needs on the fly, without the need to use a complex workflow editor."

*The new product.* Parcha had also noticed that compliance analysts at every institution spend hours on Google researching businesses and individuals. That open-source research is time-consuming, unauditable and difficult to standardize. Anthropic's customer case study reports that Parcha used the Agent SDK to develop a fully agentic open-source intelligence research product for these analysts in two weeks. The case study calls it essentially "Perplexity for AML compliance," where AML stands for anti-money laundering.

*The reported results.* Compliance processes that previously took months of custom development now deploy rapidly with institution-specific configurations, the case study says, and Parcha can serve more types of customers in a more self-serve way. For Parcha's clients, it lists three benefits: faster onboarding, stronger security and the ability to innovate without regulatory friction.